Claude Code Review and Claude Security are both rated Not available for a Claude Enterprise organization while the HIPAA configuration is applied. Claude Code Review reviews GitHub pull requests, and Claude Security is the managed service that monitors repositories. Since neither can be turned on under that configuration, the question of coverage under the organization's Business Associate Agreement (BAA) with Anthropic doesn't come up for them.